Section, which pivoted from leadership training to AI upskilling in early 2023, broadened its work over the two years before Anthropic's case study on the company. The case study says Section evolved to help companies in three ways: building their AI transformation plans, upskilling their workforce on AI, and redesigning high-impact workflows so that they leverage AI.